Processing a raw video frame from the Zoom Video SDK for Windows can be done plane by plane or on the whole buffer. For individual planes, an app calls `GetYBuffer()`, `GetUBuffer()` and `GetVBuffer()`. For the complete YUV data, it calls `GetBuffer()` together with `GetBufferLen()`. `GetAlphaBuffer()` provides the optional alpha channel. The class that carries these accessors is `YUVRawDataI420`, described in the Windows reference of the partner-built Zoom plugin in anthropics/knowledge-work-plugins.

```cpp
// data is a YUVRawDataI420*
char* y = data->GetYBuffer();
char* u = data->GetUBuffer();
char* v = data->GetVBuffer();
char* alpha = data->GetAlphaBuffer();   // optional
char* full = data->GetBuffer();
unsigned int len = data->GetBufferLen();
```